# Reference: startup notices for CLAUDE_CODE_EVEN_MORE_DANGEROUSLY_SKIP_PERMISSIONS

Claude Code v2.1.311 or later accepts this environment variable to drop the prompt for `rm` and `rmdir` on critical paths, such as the working directory itself, in `bypassPermissions` mode. It takes away a safety prompt for destructive deletes like `rm -rf ~` and suits only an isolated environment whose contents you can afford to lose. At startup, Claude Code prints a line about the variable in one of the following wordings.

**`is set, so dangerous rm commands can run without a prompt`**
The variable is accepted. After managed settings and plugin hooks have loaded, critical-path removals can go ahead with no prompt.

**`has no effect in this session`**
**`has no effect on dangerous rm commands in this session`**
These two mean the same thing. For the full length of the session, critical-path removals are prompted or denied as they normally would be.

**`has no effect while the Windows registry cannot be read for managed settings`**
This state can be temporary. The normal prompt or denial applies at first, but if Claude Code later reads the registry successfully, the variable becomes active in the running session and no restart is needed.

The difference between the last two groups is duration. The `in this session` wordings hold until the session ends, while the registry wording can clear by itself.

**A notice you didn't ask for.** Any of these lines shows that the variable is present in the environment that launched Claude Code. If you didn't put it there, locate where it is defined, such as a shell profile, and remove it.